**Sample server API key: the replacement sequence**

The sample server API key `<pick-a-strong-server-api-key>` is publicly known, and self-hosted Claude Managed Agents won't start with it after an upgrade from 0.17.0 or earlier. Replace it on the running release while no session is running:

1. Stop clients and your own workers, then wait for sandboxes to save memory store files.
2. Run `openssl rand -hex 32`.
3. Set the result as `CMA_SERVER__API_KEY`.
4. Save the logs.
5. Restart the server.
6. Give clients the key, then start them and your workers.

Clients still sending the sample key get a `401` error.